# Worked example: from one walkthrough to a team skill in Claude Cowork

A finance analyst has walkthrough notes for Order-to-Cash and uses Claude Cowork to document the process for SOX. The task, estimated at 10 minutes, yields a process narrative, a flowchart, and a risk and control matrix (RCM) that ties each risk to a control, owner and frequency.

**Drafting.** Her prompt opens with "Here's how this process actually runs." She wants the documents anchored in how work is done today and not in last year's narrative, because auditors will walk the current process and the matrix has to match it.

She includes two requests for flags. The first, "flag any step where a control looks missing," brings gaps to light during documentation, while they are easy to fix. The second, "flag anything you're not confident about," gives her a place to start reviewing.

**Saving the method.** Once the draft is right, she tells Claude her team's rules, including the RCM columns and the control-ID scheme. Then she writes:

```text
Make what we've done in this task so far into a skill called /controls-package.
```

She reviews the resulting skill and checks whether Claude has saved it, saving it herself if not.

**Sharing.** The `/controls-package` skill now holds the team's RCM columns, control-ID scheme and narrative voice. She shares it with her teammates, so every process owner produces the same package and internal audit sees a single consistent format across the cycle.